`create_file_with_content` is the Zoom Docs MCP tool that creates a Zoom Doc. It takes `file_name` and `content`, and the partner-built Zoom plugin's example fills `content` with Markdown text, a heading followed by a list item. An optional third parameter, `parent_id`, places the document under a specific folder or parent object. The example comes from the plugin's zoom-mcp skill in Anthropic's knowledge-work-plugins repository.

```text
create_file_with_content
  file_name: "Q1 Planning — Action Items"
  content: "# Action Items\n\n- Owner: ..."
```